SDK tracing for a Managed Agents self-hosted sandbox has two prerequisites. First, configure Anthropic SDK tracing inside the process that runs the environment worker: install the latest SDK, register an OpenTelemetry tracer provider (the object that creates spans and hands them to your exporter), point an OTLP exporter at your observability platform, and set the SDK options you want. Second, permit network traffic from the sandbox to that platform or to your OpenTelemetry Collector. The worker in the Python, TypeScript, and Go SDKs then supplies its tool and request spans.